**Tracing Claude Approvals charges to the policy file**

A Code Review charge when a pull request opens, and another at every push, can come from a policy that lists `claude/code_review` under `advisory` or tests it in a condition such as this:

```yaml
      - { if: "claude/code_review = pass", verdict: { claude: approves, seats: 1 } }
```

Other charges arise whenever a run of `claude/diff` or of a custom classifier calls a model. To put a per-run limit on a custom classifier in Claude Approvals, set its `budget` key.